**`${CLAUDE_PLUGIN_ROOT}`**

`${CLAUDE_PLUGIN_ROOT}` is a special environment variable available in the slash commands of Claude Code plugins. It resolves to the absolute path of the plugin's directory. According to the plugin-dev plugin's command-development reference, the variable enables portable paths within a plugin, lets a command reference the plugin's files and scripts, works across different installations, and is essential for plugin operations that involve multiple files.